context7 is an MCP (Model Context Protocol) server that the claude-automation-recommender skill, in the Claude Code Setup plugin, suggests for projects built on popular libraries or SDKs. The skill's triggers cover frontend frameworks (React, Vue, Angular), backend frameworks (Express, FastAPI, Django), ORMs (Prisma, Drizzle), third-party APIs (Stripe, Twilio, SendGrid), cloud SDKs (AWS SDK, Google Cloud) and AI/ML libraries (LangChain, OpenAI SDK). According to the skill, context7's value is that Claude pulls live documentation rather than depending on training data, which reduces hallucinated APIs and outdated patterns.